Kenji, the IT lead at an imaging center, wants to finish the whole Claude rollout in one sitting: flip the organization setting, enable cloud work right away, and deal with laptops next week.

Claude Code setup under the unified HIPAA configuration, a Claude Enterprise setting, follows a different order:

1. Before the configuration is applied, prepare developers' computers, starting with a backup of local work, and read what applying it changes.
2. After it's applied, confirm the configuration on a computer, then check which cloud features stayed on.
3. At least 1 hour after it's applied, turn on cloud sessions and Remote Control, if the organization plans to use them.

Laptops come first because, once the configuration is applied, computers can permanently delete idle local work. Managing local session data continues afterwards as an ongoing task.